The web framework behind a camping gear retailer's Claude reviewer returns HTTP 422 whenever no handler matches a payload. The developer asks what should replace that default, with upload scanning planned for next quarter.

The reviewer is an AI security server for Inference hooks (Claude Enterprise organizations only). A frame whose top-level `type` is unrecognized is a new event type, and it still needs a verdict. The fallback is HTTP 200 with:

```json
{"action": "allow"}
```

A 422 would be a webhook failure, and sustained failures trip the circuit breaker that stops enforcement.

The fallback affects the upload plan. To a server without file rules, a file frame is an unknown frame, so every file is allowed. The developer must deploy rules for the file frame first, and an Owner turns on **Check files** only afterward.